Picking between two Claude models that both give 1M tokens of context, 128K max output and `medium` default effort comes down to price, knowledge date and thinking. Pricing from $0.10 input and $0.50 output per million tokens, adaptive thinking and a Jun 2026 reliable knowledge cutoff point to Claude Haiku 5.5. A $2 input and $10 output price, always-on adaptive thinking and an Oct 2026 cutoff point to Claude Sonnet 5.6.